Anthropic's April 2026 agent harness article challenged the common assumption that every tool result should flow back through Claude's context window. It said that processing results as tokens can be slow, costly and unnecessary when a result only needs passing to the next tool, or when Claude cares about a small slice of the output. Its example was reading a large table to reason about a single column. Hard-coded filters in tool design can tackle this, but the harness (the software around the model) is still making an orchestration decision that Claude is better positioned to make.